A developer was waiting on results from several running security scans, but they never finished, and he wonders whether someone stopped them. In the Compliance API, the feed at `GET /v1/compliance/activities` includes a `claude_code_security_scan_cancelled` activity for this case. It is recorded when in-flight Claude Code Security scans, meaning scans still underway, are cancelled for a project. The entry points to the project through `scan_project_id`, the tagged ID of the scan project, and includes a numeric field named `scans_cancelled`. It also carries an `actor` field and an optional `created_at`, which help him see who acted and when. To find the relevant entries, he filters by activity type and looks for his project's ID in the results.

```
GET /v1/compliance/activities?activity_types[]=claude_code_security_scan_cancelled
```